Retiring a Claude Managed Agents environment (beta) does not have to interrupt the sessions that use it. A team can make the environment read-only and let its existing sessions continue, whereas deletion is possible only when no session references the environment. The read-only option is called archiving, and the Anthropic Go SDK performs it with `client.Beta.Environments.Archive`.

```go
if _, err := client.Beta.Environments.Archive(ctx, environment.ID, anthropic.BetaEnvironmentArchiveParams{}); err != nil {
    panic(err)
}
```